For prompt caching on the Claude API, the 1-hour cache duration changed status on August 13, 2025. Until then, using it required a beta header on the request. Anthropic removed that requirement, so a developer who chose the 1-hour duration for cached prompt content could send requests with no beta header for that feature.